Once a fan-out finishes, the results of many subagents have to be collected, and Anthropic's orchestration mode example for the Claude API (a session switch for default parallel delegation) wants them as structured JSON instead of paragraphs. It gets that format by giving each subagent a dedicated tool named `report_findings`. For shell access, the same example relies on local execution of an Anthropic-defined tool, identified as `bash_20250124`.